A library consortium's Claude-powered cataloguing tool has 900 eval records. After many rounds of choosing whichever version scored best on the unread records, the lead developer wants a final figure that played no part in those choices.

A large set, about 150 cases or more, can optionally be carved three ways for eval hill-climbing. Train holds the transcripts that the analyzer, the step proposing changes, reads each round. Validation is scored each round and picks the winner. Test is held back until the end, so the final number is untouched by round selection. This differs from the default two-way split, where test is scored every round and chooses the winning round itself.

With 900 records the consortium has room for all three slices. The split is fixed once and left unchanged. For most evals, though, the additional bookkeeping isn't worth it.